**MCP connector naming guide for Claude Opus 5.6**

The MCP connector returns a 400 error on Claude Opus 5.6 for some server names that Claude Opus 5.5 accepts. Names fall into three groups:

- Short names of ASCII letters, digits, hyphens, and underscores need no change.
- A name with a colon, such as `localhost:8080`, fails.
- Any other name should be tested, and the server renamed if the API rejects it.